**Refactoring: a helper that connects to MCP, defers `Close()`, and returns the tools. Safe?**

*The plan is to tidy my Go setup code and run Claude's tool runner in the caller.*

That ordering closes the session too early. A deferred `Close()` fires when the helper returns, and an MCP session that supplies tools to the beta tool runner in Anthropic's Go SDK has to stay open until the runner is done. Put the `defer` in a function that outlasts the run:

```go
mcpClient := mcpsdk.NewClient(&mcpsdk.Implementation{Name: "my-app", Version: "1.0.0"}, nil)
session, err := mcpClient.Connect(ctx, &mcpsdk.CommandTransport{Command: exec.Command("mcp-server")}, nil)
if err != nil { log.Fatal(err) }
defer session.Close() // keep it open until the runner is done
```

Here `mcpsdk` is the alias for `github.com/modelcontextprotocol/go-sdk/mcp`. Convert the tools with `mcp.NewBetaTool`, then create and finish the runner before that function exits.